**We'd love to show the advisor's plan in our debugging panel, but all we get is an encrypted blob. What do we change?**

Change the advisor model. In the Claude Messages API advisor tool (beta, header `advisor-tool-2026-03-01`), your application can read the advice only when the advisor returns plaintext, as `claude-opus-4-8` does:

```json
{"type": "advisor_20260301", "name": "advisor", "model": "claude-opus-4-8"}
```

The advice then arrives as `advisor_result` content with a `text` field you can display. Claude Opus 4.7, Claude Opus 4.6, Claude Sonnet 5 and Claude Sonnet 4.6 are also plaintext advisors.

There is one catch. The executor, which is the model running your request, must accept the advisor you pick. Some executors pair only with advisors that return encrypted advice, and with such an executor no plaintext advisor is available.